In Claude Managed Agents (beta), sandbox-per-session names a deployment pattern for self-hosted environments, where agent sessions run in sandboxes that you operate. Each session receives a newly created sandbox, and that sandbox can carry a filesystem, resource limits, and network controls that belong to it alone. You can build the pattern with Anthropic's Helm chart on Kubernetes, with a spawn script that the `ant` CLI calls, or with the SDK poller, in which your own code claims work and starts the sandbox.